**What was Claude for Teachers when it first came out, before the district version?**

Anthropic introduced Claude for Teachers in July 2026 as a way for verified U.S. K-12 educators to use premium Claude capabilities for free. Those capabilities include teaching skills grounded in learning science and a direct connection to academic standards in all 50 states, along with high-quality curricula mapped to those standards. The version for schools and districts, a free Enterprise offering, followed on August 28, 2026.